Getting from a finished moderation prompt to a usable verdict takes three Python statements with the Claude API: send the prompt as a user message, pick the text block out of the reply, and decode its JSON. Anthropic's content moderation examples set `max_tokens=200` and choose the Haiku model `claude-haiku-4-5-20251001` to keep costs lower. The calls that do the work are `client.messages.create`, `next` and `json.loads`, where `client` is `anthropic.Anthropic()`.

```python
response = client.messages.create(
    model="claude-haiku-4-5-20251001",  # Using the Haiku model for lower costs
    max_tokens=200,
    messages=[{"role": "user", "content": assessment_prompt}],
)

text_block = next(block for block in response.content if block.type == "text")
assessment = json.loads(text_block.text)
```